**Age timeline: planning triggers in the `/pre-meeting` skill**

Planning Opportunities is the part of the `/pre-meeting` prep doc (from Anthropic's Claude for Financial Advisors plugin) that lists proactive items: rebalancing, tax-loss harvesting, Roth conversion, RMD/QCD planning, 529 funding, beneficiary review and insurance gaps. To find age-driven items, the skill has Claude compare the household's key dates with a set of milestones. Any member who is at or approaching one is listed as an opportunity.

| Age | Trigger |
| :-- | :-- |
| 50 | Catch-up contributions |
| 59½ | Penalty-free withdrawals |
| 62-70 | Social Security |
| 65 | Medicare |
| RMD age | Required minimum distributions |

The last milestone has no single age. If the CRM records an RMD age, the skill uses it. Otherwise birth year decides:

- **Born before 1951:** the member has already reached RMD age.
- **Born 1951-1959:** the RMD age is 73.
- **Born 1960 or later:** the RMD age is 75.

Data from the planning platform MoneyGuide also belongs under Planning Opportunities. Its own net worth, probability of success and goals are included as color and quoted exactly as they came back; they never form a separate plan section. The skill never computes or invents a plan probability, a funded status or a Monte Carlo result, so a probability of success in the prep doc is MoneyGuide's number rather than one Claude produced.